**The event log after Stop in the Chat SDK × Managed Agents quickstart**

The event log is the server-side record of a Managed Agents session, and in Anthropic's Chat SDK × Managed Agents quickstart it retains the replies of a turn that the user stopped. The bridge, which forwards session messages to the browser, discards those replies instead of posting them into the user's new request. They remain in the log all the same. Once the abandoned turn has finished, picking the chat again from the sidebar replays the whole conversation, including the replies that were never delivered live.